# How to edit a Framer website from a Claude chat

The Framer plugin appears in the Claude marketplace on claude.com with the tagline "Design, update, and publish websites with Framer." It lets a person work on a Framer website from inside a chat with Claude, where Claude acts as the agent carrying out the requests. The listing page has an "Add to Claude" link.

**1. Connect your Framer account.** Linking the account is the first step that the listing gives.

**2. Share a project link.** Give Claude the link to the Framer project you want to work on.

**3. Describe the work.** Say what you want to build, or what you want changed on the site.

**4. Refine the result.** Two routes are open at this stage. You can stay in the chat and keep iterating with your agent, or you can open Framer and use its visual editor to review and refine what was produced.

**5. Publish when you are ready.** This step also offers a choice. You can publish the changes yourself, or you can ask the agent to publish them for you.

Steps 1 through 3 are the inputs the user supplies: an account connection, a project link and a description. Steps 4 and 5 are the points where the user decides whether to act directly or to hand the task to the agent.